A game studio uses a Claude Managed Agents agent to work on its level-editor codebase, which is hosted on GitHub. The studio's Claude skills sit in that same repository, and a developer has been planning a script to copy them to the agent before every run.

Managed Agents sessions can load skills straight from a GitHub repository. When a session mounts a repository, any skills in the repository's root `.claude/skills` directory are discovered automatically at session start. They are then available to the agent for that session.

The studio needs to do two things: keep its skills in `.claude/skills` at the root of the repository, and mount that repository on the session. Because discovery happens at session start, the skills should be in that directory before the session begins.